A coding bootcamp creates a workspace for each new cohort with a Python script and tidies up afterward with shell commands. The instructor who maintains both is wary of upgrading mid-term, fearing that the calls marked "beta" will vanish.

They were kept. On September 30, 2026, Admin API methods for areas such as workspaces, members, invites, and API keys came out of beta in these releases: Python SDK 1.10.0, TypeScript SDK 0.130.0, C# SDK 12.52.0, Go SDK 1.77.0, Java SDK 2.67.0, PHP SDK 0.53.0, Ruby SDK 1.75.0, and version 1.37.0 of the `ant` CLI. In the SDKs the methods were called under `client.organization`, and in the CLI under `ant organization`.

Those same releases still included `client.beta.organization` and `ant beta:organization`. The instructor can install Python SDK 1.10.0 and `ant` 1.37.0 first, then rename the calls one at a time.